The primary thread of a Claude Managed Agents (beta) multiagent session collects the requests that subagents address to the client. Every subagent runs in its own thread, a context-isolated event stream, yet a tool call waiting for approval or a call that needs a custom tool result is cross-posted to the primary thread. Each cross-posted request has a `session_thread_id` field naming the thread where it originated. The client can therefore service all subagents from the session stream and has no need to follow their individual thread streams for these requests.